A contract uploaded by a counterparty can carry text designed to manipulate the person reviewing it or the tools that process it afterward. Because of that risk, the `diligence-grid` cookbook in anthropics/claude-for-legal regards everything in the virtual data room as untrusted, including contracts, board minutes, side letters and counterparty uploads. Its design splits the work into four isolated tiers, with the stated aim of keeping the worker that holds Write, and the MCP hand, away from those documents.